A user's instruction, the result of a tool call and an update on status look like different things, yet on Anthropic's managed agent harness all three are messages passing between the application and the agent. The service retains the record of them, and the complete history can be retrieved by the application. Claude Managed Agents, which has beta status, names these messages events.